**Revvity Signals AI: just a search box with Claude in front?**

Not according to its Claude marketplace listing, which says Revvity Signals AI goes beyond search. The listing names five kinds of output it can generate: insights, summaries, reports, comparisons and recommendations. It describes these as "grounded in trusted scientific data, provenance and workflow context," meaning the outputs are tied to the underlying data, to where that data came from, and to the workflow around it. The listing frames the aim as "turning information into understanding, decisions and action." These are the listing's own claims about what the connection between Claude.AI assistants and the Revvity Signals platform does.